**Creating a file with the beta Messages API memory tool**

Making a file with the memory tool in the Claude Platform's beta Messages API calls for two pieces of information: the content to be written and the location of the file. The content is passed as the string `file_text`, and the location as the string `path`. With `command` set to `"create"`, the resulting object is a `BetaMemoryTool20250818CreateCommand`.

```
command: "create"
file_text: string
path: string
```